**Naming convention for batch fields in PHP**

*Longtime snake_case person. Before I type `processing_status` and `max_tokens` everywhere in my Claude Message Batches code, which style does the PHP SDK use?*

It uses camelCase. These are the four names you'll meet in a typical batch script:

- `maxTokens` goes inside a request's `params` array.
- `processingStatus` sits on the batch, and you poll it until it's `'ended'`.
- `stopReason` is on a result's message: `$entry->result->message->stopReason`.
- `customID` is on a result entry: `$entry->customID`.

Watch the last one, because both letters of `ID` are capitals. When building requests, you may write that key as `customID` or `custom_id`, but `customId` is sent as written and leaves the request without a `custom_id`.

```php
['customID' => 'req-1', 'params' => ['model' => 'claude-opus-5-6', 'maxTokens' => 1024, 'messages' => [...]]]
```